`deny` is the right answer to a paused Claude Managed Agents tool call when nobody is watching the run. Calls can pause for approval when the agent toolset uses the `auto` permission policy (Anthropic Go SDK 1.72.0 or later), and the application's session event loop supplies the response. That loop should never be written to answer `allow` to every paused call.